Code that uses the `AnthropicBedrock` SDK client, or that calls the `InvokeModel` or `Converse` API, belongs with Claude on Amazon Bedrock (`bedrock-runtime`). Requests to the Messages API at `/anthropic/v1/messages` go with the other path, Claude in Amazon Bedrock (`bedrock-mantle`). The product names differ only in "on" versus "in", so the identifiers in parentheses are the easier way to tell them apart.